`rate_limit_error`, returned by the Claude API with HTTP status 429, has two possible causes. One is sending too many requests, and that case is retryable. The other is reaching a monthly spend cap, and that case is not retryable. Because both causes share a status code and an error type, seeing a 429 does not by itself establish that a retry is appropriate.